The computer use tool gives Claude screenshots of a desktop and lets it use the mouse and keyboard. It is made up of 17 tools. In the Python and TypeScript SDKs, a beta computer toolset class runs it on select models through the Messages API. The SDK passes each call that clears the configured checks to a driver, the developer-supplied code that operates the desktop, and builds the `tool_result` from what the driver returns.